# Worked example: adding and deleting a Bundle credential through the Claude Tag API

An administrator's script manages the credentials of a Claude Tag Bundle through the Claude Tag API, which is in beta for Claude Enterprise organizations.

**Adding the credential.** The first request returns `503`. That status doesn't say whether the credential was stored, so the script backs off and resends the same request. The resend returns `credential_already_exists`, which is what happens when the first request was stored. An added domain entry behaves the same way, with the code `domain_already_exists`.

**Deleting it later.** Weeks afterward, the script sends a `DELETE` with the credential ID it saved. It receives `503`, resends, and receives `404`. For a `DELETE`, a `404` on the resend means that the resource is already gone, but a credential needs one check first. When a person replaces a credential's secret in claude.ai, the credential gets another ID, and the old ID returns `404` even though nothing was deleted.

**The check.** The script lists the Bundle's credentials and looks for an entry with the same name and hosts. In this case it finds one under a different ID, because a colleague replaced the secret. The script repeats the deletion with the current ID. Had no entry matched, it would have accepted the `404` as confirmation that the credential was gone.

**A different failure on the list call.** Suppose the list request had returned `403` with no error code. One cause to check is whether the organization uses a customer-managed encryption key (CMEK). With CMEK, any request for a Bundle's credentials, repositories, plugins or domain entries can be refused this way, even one that only reads. The next step is to ask the Anthropic account team which restrictions on Bundle changes apply.